Campfire is a listing in the Claude marketplace, found at claude.com/marketplace/plugins/campfire. Its tagline reads "Search, analyze, and export Campfire data". The integration connects Claude to a user's Campfire ERP (enterprise resource planning system), and the listing says it lets people search, analyze, and retrieve data from that ERP directly in Claude. The listing page carries an "Add to Claude" link.